Close to 1,000 monthly business reviews in one week is the company record reported for Impel's account team. Helping make that volume possible were briefs drafted by Claude straight from Snowflake, which brought the time to build each review down to about 30 minutes. The record is described in Anthropic's customer story on Impel, a provider of vertical AI for automotive dealers and OEMs.